**Three `setGlobal` calls in Claude tracing code: why not one?**

*I inherited TypeScript code that traces Anthropic SDK calls, and it has three lines starting with `setGlobal`. They look like the same thing done three times. What's the difference?*

They register three different OpenTelemetry components, through the `trace`, `context` and `propagation` exports of `@opentelemetry/api`.

- `trace.setGlobalTracerProvider(provider)` registers the tracer provider. It must run before the first Anthropic SDK call that should be traced.
- `context.setGlobalContextManager(new AsyncLocalStorageContextManager())` installs the context manager, which allows SDK spans to nest beneath your application's spans.
- `propagation.setGlobalPropagator(...)` supplies the propagator that the SDK uses for sending the `traceparent` and `baggage` headers.

The third call is easy to mistake for a duplicate of the first, but `TracerProvider` from `@opentelemetry/sdk-trace` registers no propagator.